**Q: Enterprise Data Controls vs. Enterprise Frontier Safeguards on Claude Platform: which does what, and how do we get them?**

They address different setups. Enterprise Data Controls, which is in beta on Claude Platform, lets you turn off Anthropic Human Review on Anthropic-managed storage. Anthropic Human Review is the process in which a small team at Anthropic reviews what automated safety monitoring finds in your prompts and responses.

Enterprise Frontier Safeguards (EFS) lets you bring your own storage and do your own review.

Eligible enterprise organizations on Claude Platform can get both by accepting the terms from the Programs page in the Claude Console, at https://platform.claude.com/settings/programs.